**Planning the production version**

A software architect at a property-management company liked the 50-line JavaScript dice demo and now has to design the real thing: tools that search listings and pull maintenance histories. Some queries are slow, some return a lot of data, and different staff will connect. His first instinct is to copy the demo and add tools until it's done.

A real MCP server for Claude, the program that gives Claude callable tools and appears to users as a connector, should be planned around what Claude's client supports. Three areas to settle early are authentication, result size limits, and timeouts. His large histories need checking against the size limits, and his slow searches against the timeouts. Authentication needs its own work because the quickstart's `roll_dice` server has none and lets anyone who can reach it call its tools.